# Self-Test: Spot the Problem in a Support-Desk Agent Built for Claude Opus 5

Each item describes something in a support agent's prompt or request code. Name the problem, then check the answer. The first four items come from an example run of `/claude-api prompt-audit`, a Claude Code command that reports text written for a different model.

**1. The request code sends `budget_tokens`.**
Claude Opus 5 answers with a 400, so the code fails against its own target model. Of the audit's 10 findings, this was the single outage, and the other findings concerned quality.

**2. One line says to confirm before every refund. Another says to process every eligible refund immediately.**
These rules contradict each other. The audit found a second live contradiction too: one line asking for a complete recap and also capping the reply at three sentences.

**3. The prompt defines a `<scratchpad>` and tells the model to "reason step by step."**
The audit said this is now a request parameter rather than prose.

**4. A 6-step procedure is mandatory, and the prompt adds "investigate fully even when the ticket looks simple."**
The combination forced four tool calls on a ticket as small as "where's my package."

**5. The prompt says "be maximally thorough" and "verify twice."**
Such lines are usually written to compensate for an older model. A newer model over-obeys them, spending billed tool rounds and output on work that improves nothing in accuracy. Anthropic's support-desk evaluation measured both removals on Claude Opus 5: dropping "verify twice" lowered cost per ticket, and dropping "be maximally thorough" lowered it almost as far.

**Bonus: which item stops the agent from running at all?**
Item 1. The remaining items are quality issues, not outages.